A university student has been running Anthropic's Computer Use Demo for a class project and wants to give something back, but she has never sent changes to a company's repository and does not know where the rules are written down.

The rules are in `computer-use-demo/CONTRIBUTING.md`, a file in Anthropic's GitHub repository anthropics/claude-quickstarts. It sets out the process and guidelines for contributing to the Computer Use Demo quickstart, including the contribution policy, development setup, coding standards, testing, commits and pull requests.

Its first topic is conduct. Contributors are asked to "be respectful and constructive in all interactions," and the project states its aim as maintaining a welcoming and inclusive environment for all contributors. Because the request covers all interactions, it applies to the student's issue comments and her replies to reviewers. If she has questions, the file directs her to open an issue for discussion.